**Q: What are the steps when SSH remote sessions in Claude Desktop fail on Windows because `ssh-keygen.exe` seems to be missing?**

Work through these in order:

1. If you set `sshClientPath`, the setting that names an SSH program for Claude Desktop, look for `ssh-keygen.exe` beside that program.
2. As the user who runs Claude Desktop, open a new Command Prompt or PowerShell window and run:

   ```text
   where.exe ssh-keygen
   ```

3. If neither step finds the program, install Win32-OpenSSH 9.4 or later. Then run the same command again to confirm that it's on the user's `PATH`.
4. Quit and reopen Claude Desktop.

Claude Desktop's built-in SSH client fails its host key check, even for a known key, when it can't run `ssh-keygen`.